**Questions students ask about the law-student case-brief skill**

*Will it write my brief if I give it a case name?*
No. The case-brief skill in the law-student plugin of Anthropic's claude-for-legal repository declines to produce a full brief from a name alone, and it refuses "Summarize this case for me", even on request.

*Why not?*
It follows a hard "don't brief it for me" rule. The reasoning is that a student will not remember a brief they did not write. So in every mode the default is scaffolding: a template with questions for the student to answer, followed by review, pushback and suggestions about what is missing.

*Does explain-to-me mode get around that?*
It does not. That mode keeps the workflow of drill-me mode in a softer tone, taking the student section by section with structural prompts, and it still waits for the student to supply the content. It explains what a good brief looks like and guides the writing.

*Is there any exception?*
One. A student who has read the case and is stuck on wording can explicitly override the rule. Claude then offers a minimal starter marked with `[VERIFY]` flags and asks the student to rewrite it in their own words before it reaches an outline.

*What will I be filling in?*
Your own captured format, if there is one. Otherwise the skill uses a default Markdown template headed by the case name and cite, with Court (court and year), Facts, Procedural posture, Issue, Holding, Reasoning, Rule and Notes. Notes covers a dissent worth knowing, whether the case is distinguishable on its facts, and how the professor emphasized it.